**Vision support at a glance**

Vision is the Claude capability that lets a Messages API request contain images alongside text. Two source types deliver an image: `base64` and `url`. Four media types are supported:

* `image/jpeg` for JPEG
* `image/png` for PNG
* `image/gif` for GIF
* `image/webp` for WebP

A request therefore involves two choices, the image's format from this list and the source type that supplies it.